`client_assertion_type` and `client_assertion` are the two body fields that carry a client assertion, the short-lived JWT from your identity provider, in a pushed authorization request to `auth.claude.com`. They don't apply to every app that uses Sign in with Claude (beta). A public client has no assertion to send, so its `POST` to `/v1/oauth/par` omits both fields and keeps the rest: `response_type`, `client_id`, `redirect_uri`, `scope`, `state`, `nonce`, `code_challenge` and `code_challenge_method`.